**Q: I'm fairly new to administering Claude Desktop. Is there a setting for defining projects through our configuration, and what does it look like in a JSON file?**

There is. Claude Desktop v20.10192.0 (2026-12-29) added a managed configuration key called `managedProjects`, labeled Managed projects. Its type is an array of objects. For plist or registry deployment through MDM, the key name is `managedProjects`. For a local file or bootstrap remote configuration, it goes inside the `workspace` object:

```json
{
  "workspace": {
    "managedProjects": [
      {
        "id": "<string>",
        "name": "<string>",
        "description": "<string>",
        "instructions": "<string>"
      }
    ]
  }
}
```

Each object in the array has four string fields: `id`, `name`, `description` and `instructions`. Replace each `<string>` placeholder with your own value.